Reviewing a pull request for a recipe-planning app, a Java developer notices that two classes start AI agent runs differently. One passes a bare ID, and the other builds a typed object. She flags the difference as a likely bug.

Both are valid in Claude Managed Agents (beta). When a session is created with `client.beta().sessions().create` in the Anthropic Java SDK, it can reference its agent in either of two ways. The short form passes the ID directly:

```java
.agent(agent.id())
```

The typed form is built with `BetaManagedAgentsAgentParams.builder()...build()`, using this import:

```java
import com.anthropic.models.beta.sessions.BetaManagedAgentsAgentParams;
```

Whichever form a class uses, it refers to an agent that must already exist. Agents are persistent, so the app creates its recipe agent once during setup, stores the ID, and uses that ID for each session.